`secret_name` and the MCP server URL are the two keys that identify credentials inside a Claude Managed Agents (beta) vault, the credential store that Anthropic manages. Which one applies depends on the kind of credential. An environment-variable credential is keyed by `secret_name`, the name of the variable, such as `NOTION_API_KEY`. An MCP credential is keyed by the URL of its MCP server, given as `mcp_server_url`, such as `https://mcp.notion.com/mcp`.